**Can an existing Claude chat be moved into a project?**

*I had a long, useful conversation with Claude before I'd created a project for that topic. I thought chats had to start inside a project to belong to it. Do I need to begin again?*

There's no need to start over, because a standalone chat can be moved into a project. Click the three-dot menu ("···") next to the chat name and choose "Add to project." A Move chat modal opens, where you browse or search for the correct project and click it to move the chat. The same dropdown menu within the chat also lets you remove a chat from a project or move it from one project to another.